**What the virtual machine on members' computers inherits from the Claude Science app**

After an organization moves from the standalone Claude Science app to Claude Science in Claude, the virtual machine on each member's computer picks up one piece of the old configuration, even though most app settings are left behind. HIPAA organizations don't get this transfer. For all other organizations, the item that carries over to that virtual machine is the organization's package mirror.